Nadia installs a Claude Code plugin that promises a few commands and a connection to her team's ticket system. The commands work, but the ticket tools never show up. Among the plugin errors she finds this line:

```text
mcp-servers path not read: ./sub/../x.json is absolute or has a ".." part
```

A `path not read` message in Claude Code means that the plugin names a file defining MCP or LSP servers, and Claude Code declined to read that file because of how its path is written. The failure is partial. Claude Code loads the rest of the plugin and leaves out only the servers defined in that file, which explains why Nadia's commands run while the MCP server is missing. Since she doesn't maintain the plugin, her step is to send the message to its author.